**We run services on Cloud Run, a few Cloud Functions and a GKE cluster. I assume each needs its own federation issuer registered with Anthropic so they stay separate. Correct?**

No, one issuer is enough. In Claude API Workload Identity Federation (WIF), a single federation issuer with the URL `https://accounts.google.com` serves Cloud Run, Compute Engine (GCE), Cloud Functions, App Engine, and GKE with Workload Identity. Tokens from all of those surfaces name the same Google issuer.

Tell your workloads apart with federation rules. A rule matches claims in the identity token, such as `sub` and `email`, and targets an Anthropic service account.

The GKE case assumes Kubernetes service accounts bound to Google service accounts. Pods that use the cluster's own OIDC issuer with a projected `serviceAccountToken` volume have a cluster-specific issuer instead.